**My team uses Claude Platform on AWS. I assumed self-hosted workers only worked with the direct Claude API. Do we have to move over to use them?**

You can stay where you are. Prebuilt self-hosted workers are supported on Claude Platform on AWS as well as on the Claude API. These workers are the processes that pick up agent sessions from a queue and run their tool calls on your own hosts.

On either platform, support comes through the Managed Agents API, the API for Claude Managed Agents. The status is identical in both places: beta, for all models. Claude Platform on AWS is therefore not limited to a smaller model list for this feature, and the Claude API doesn't offer a non-beta version of it.